**Letting people launch an MCP App without a prompt**

One way people reach an MCP App in Claude is by asking Claude for it in a conversation. A developer who wants users to launch the app themselves, from the Artifacts page (claude.ai/artifacts) or from a pin in the sidebar, marks one of the connector's tools so that Claude can list the app there. That mark is called a global entry point. It applies to remote connectors, and the app should already render in Claude before the developer adds it. Availability also depends on the organization, the kind of connector and the user's account.